Running inference on a cloud platform doesn't mean that end customers get registered there. A gateway that calls Claude through Microsoft Foundry, Vertex AI or Amazon Bedrock has nowhere on those three platforms to create a user profile, the customer record used for request attribution, because they don't offer the `/v1/user_profiles` endpoints. Registration has to happen in a Claude API organization instead. If the gateway's traffic goes through Bedrock or Vertex AI, registering in a Claude Platform on AWS organization is also accepted.